In the Claude API's organization endpoints, each telemetry destination has a workspace list, and the path `/v1/organizations/telemetry_destinations/{destination_id}/workspaces` is where that list is managed. Three operations live under it: one lists the workspaces, one adds a single workspace, and one removes a single workspace.

```
GET    /v1/organizations/telemetry_destinations/{destination_id}/workspaces
POST   /v1/organizations/telemetry_destinations/{destination_id}/workspaces/{workspace_id}
DELETE /v1/organizations/telemetry_destinations/{destination_id}/workspaces/{workspace_id}
```

The `{destination_id}` segment picks out the destination in all three, while add and remove also take a `{workspace_id}`.